Mei, a backend developer, spots a typo in an error message while discussing a bug in her team's Slack channel. She doesn't want to switch branches on her laptop for such a small fix, and she doesn't want a code snippet pasted into chat that someone must then copy by hand.

Claude Tag, which puts Claude inside a team's Slack channels, fits this job. Mei tags `@Claude` and describes the fix. Claude clones the GitHub repository into an ephemeral cloud sandbox, not her machine, edits it there, and pushes the change back to GitHub.

For code work, the result is usually a draft pull request opened under the Claude GitHub App. Claude posts the link in the Slack thread where she asked, so Mei and her reviewers can open the pull request from the conversation.